Knowing only a project's ID, a developer at a surveying firm wants to count the Claude conversations filed under it for a quarterly activity chart. His first draft filters by project and nothing else.

The Claude Compliance API needs one more input. On the chats list, the `project_ids[]` filter works only alongside at least one `user_ids[]` value:

```text
GET /v1/compliance/apps/chats?user_ids[]={user_id}&project_ids[]={project_id}
```

The job therefore has two stages. It first enumerates user IDs through List organization users, and then passes those IDs to the chats request together with the project ID. The same lookup is the opening step when a classic project (`is_coordinated` is `false`) cannot be deleted because chats are attached: it yields the chats to remove with `DELETE /v1/compliance/apps/chats/{claude_chat_id}` before retrying the project delete.